`mcp__claude_ai_Apollo_MCP__apollo_mixed_people_api_search` is the tool that the Apollo plugin's `sequence-load` skill uses to find people matching the user's targeting criteria. The skill sets `per_page` to the requested volume, or to 10 by default. Candidates for the Apollo.io outreach sequence are then presented in a numbered preview table with this header:

```
| # | Name | Title | Company | Location |
|---|---|---|---|---|
```